Every Monday a project coordinator expects a summary that Claude prepares on a schedule from Slack. Since IT tightened app access last week, the task sometimes sits unfinished and sometimes arrives with no Slack content.

The likely cause is her Claude Enterprise custom role, where the Slack connector's tools are now set to "Always ask," the level that has members confirm each call. Scheduled tasks in the cloud may wait for approval or finish without tools on that level. Scheduled tasks on a member's computer, other than Claude Code routines, behave the same way once Claude Desktop is up to date, so moving the task to her laptop is no fix.

She can ask her administrator to review those tools on the Connectors tab of the role editor, where "Always allow" lets members skip the per-call confirmation.